A home-renovation estimator runs long chains of price lookups with Claude Sonnet 5.5. To keep the agent on budget, the developer injects "Stay under the client's limit" after every lookup returns. The agent does not reliably heed it, and the developer wonders whether stronger wording would help.

Frequency is the thing to change. Claude Sonnet 5.5 can ignore the developer's own instructions and reminders if they come after every tool result, so the agent loop should not send a reminder after each one.

The fix is to remove the automatic per-result injection. When a notice does need sending, it goes in a separate mid-conversation system message (`role: "system"`) after the `user` message that holds the `tool_result` blocks. Anything the client typed stays apart from it, as a `text` block after the last `tool_result` in that `user` message.